A scheduled deployment is a Claude Managed Agents resource that has a run history and supports pausing. It can also be managed as code: deployments are among the resources that `ant apply` (in `ant` CLI version 1.30.0 or later) creates and updates from files. One risk applies in CI. If the lockfile `claude-lock.json`, which records resource IDs, never reaches the default branch, the next run creates the new resources again, scheduled deployments included. If the first run also updated a resource, the next run refuses to apply instead.